**API and GitHub triggers: where each can be added**

API triggers and GitHub triggers start a Claude Code cloud scheduled task (research preview, formerly called a routine) from an HTTP call or a repository event. They differ in where you can set them up. An API trigger is added on the web only, at claude.ai/code/routines, either while creating the task or by editing it later. The CLI can neither add one nor manage its token. A GitHub trigger is more flexible: edit the task on the web, or ask Claude in the CLI to add it.